**Q: Same query, same time range, different token totals twenty minutes apart. Is Claude's usage report buggy?**

More likely the late usage was still arriving. Anthropic's legacy Usage and Cost API is not real-time: usage typically appears within about 30 minutes after an API request completes, and delays can be longer. A time bucket (the `1m`, `1h` or `1d` interval that usage is aggregated into) that ended in the last 30 minutes or so can be empty or incomplete until its usage lands, so a later read can show more. Separately, a bucket is returned only after it ends, which means results leave out the current UTC minute, hour or day. Treat recently closed buckets as provisional and fetch them again later.